When a person on a Claude Enterprise account reaches a spending limit and needs more, they can ask for it from within Claude itself, and admins receive the request. This option is open to anyone who hits a limit. It is part of pooled budgets, the feature Anthropic announced as "A team can now share one monthly budget," under which a group shares a single monthly amount.